**Preventing Claude Tag sessions from reading each other's memory**

Memory from a private Slack channel or a group DM can be read, and even altered, by another Claude Tag session when two sessions use the same disk or the same container. Local copies of session transcripts are exposed in the same way. This risk concerns self-hosted environments, where sessions run on runners in your own network. The safeguard is to configure those runners so that every session receives a separate container.